**How to sign in to an Amazon Bedrock proxy with an identity provider in Claude Code**

Claude Code 2.1.336 added identity provider sign-in for an Amazon Bedrock proxy. The feature is for organizations managed in Anthropic's Enterprise Admin Console, and it needs one step from an admin before users can begin.

1. **The admin registers the callback.** The address to register is `/gateway-sign-in/callback`. Sign-in becomes available once this is done.
2. **The user signs in.** Inside Claude Code, run:

   ```
   /login
   ```
3. **The user checks the connection.** Run `/status`. Version 2.1.336 added rows there for these organizations: one shows the AWS profile that the organization chose, and another shows how the organization's sign-in relates to your own `ANTHROPIC_BASE_URL`.
4. **A VS Code user recovers from errors.** The extension's sign-in screen gained a "Try again" button in its error box, which checks again whether Claude Code starts and who is signed in. After the organization's sign-in has ended, the error now carries a "Sign in again" link.

Related connection changes arrived in the same version for the same organizations. A base URL is now supported on Amazon Bedrock connections, and also on Mantle, Google Cloud's Agent Platform and Microsoft Foundry connections. A Bedrock connection in AWS GovCloud with no base URL uses the FIPS endpoints.

One caution applies to anyone who maintains automation. When the organization sets `ANTHROPIC_BASE_URL`, that value is no longer given to managed hooks, managed MCP servers or credential helpers.